**Two routes into a chat, one classification shown**

At a solar installer, one estimator uploads a quote PDF to a Claude Enterprise chat, and another pulls similar text in through a connected service. The developer's conversation viewer shows a Microsoft classification only for the first.

The Compliance API can return the Microsoft Purview sensitivity labels that a file had at upload, a beta feature for Claude Enterprise organizations. For files in chats, the `purview_sensitivity_labels` field can appear in Get file metadata and in the `files` entries of Get chat messages. The Activity Feed's `claude_file_uploaded` activity can carry it too.

Some content that reaches Claude only as text has no labels in those places. Text from Claude connectors is one example, which explains the second estimator's chat. Word and PowerPoint files in a chat with code execution off are another.